A PHP application may be finished with the vault it created for a user such as Alice, where it kept her Slack MCP credential for Claude Managed Agents (beta) sessions. It can archive that vault given nothing but the ID, which looks like `vlt_01ABC...`. The Anthropic PHP SDK method for the job is `$client->beta->vaults->archive`:

```php
$vaultId = $vault->id; // "vlt_01ABC..."
$client->beta->vaults->archive($vaultId);
```